A release manager agent, added to handle new software releases, is one example of how an Anthropic engineering team brought in new agents as its projects grew in complexity. That team kept rosters of human and agent roles. Early on it learned that well-specified roles show people who is responsible for what, and that skill files defining a role simplify specialization and allow colleagues elsewhere in the company to set up agents of the same type quickly. Kristen Swanson of Anthropic's Education team reported these findings on June 24, 2026, in "Building effective human-agent teams."